`os.fdopen(handle, "w")` is the middle step of a safe credentials file update in Python for Linked billing (Claude Platform OAuth, beta). It wraps the handle of a new mode `0600` temporary file so that `json.dump` can write the customer's refreshed access token into it. `tempfile.mkstemp` creates that file beforehand, and `os.replace` renames it over the old file afterward, so the agent never reads half a file. Run the code in the sandbox as the agent's user.

```python
body = {"type": "oauth_token", "access_token": token, "expires_at": expires_at}
handle, temporary_path = tempfile.mkstemp(dir=credentials_dir)  # mode 0600
with os.fdopen(handle, "w") as temporary_file:
    json.dump(body, temporary_file)
os.replace(temporary_path, credentials_dir / f"{profile}.json")
```